If three files were edited for variant `v2` of a Claude-powered app, the `v2` directory of the `/claude-api build-eval` eval should hold three before/after snapshot pairs, one per file. They are what allows the report to show a cumulative diff against `baseline`, which goes missing when the pairs do. The earlier version of each file is named `<name>.before.<ext>`, and the edited version is named `<name>.<ext>`.